A host such as a remote session list watches the status of a non-interactive Claude Code session and may announce that Claude is waiting for input. To avoid that announcement mid-work, Claude Code v2.1.269 or later continues by default to report "running" after a turn ends, as long as background work like a workflow run or background agent is live. A dev server or other background shell command does not count. Earlier versions hold the running status when the environment variable `CLAUDE_CODE_BG_TASKS_REPORT_RUNNING` is `1`:

```json
{
  "env": {
    "CLAUDE_CODE_BG_TASKS_REPORT_RUNNING": "1"
  }
}
```